`deleted_at` is a field in the Claude Compliance API's project details that holds either a date-time string or null. It records the timestamp when an end user deleted the project, and it is null otherwise. One kind of project never has a value there: when `is_coordinated` is true, meaning the project's conversations are remote sessions, `deleted_at` is always null.